**How to retry a revocation `503`**

`503` from the Claude Platform OAuth (beta) revocation endpoint signals an unfinished request, and whatever it already ended remains ended. Retry with backoff, keeping the parameters the same and supplying a new client assertion, the short-lived JWT that authenticates your app. The retry completes the remaining work. Its list omits the connections that the earlier attempt ended, so a success response names only what the retry itself ended:

```json
{
  "revoked_connection_ids": ["ocon_01HV9Z"]
}
```